# Recipe: a per-model settings table for thinking in OpenAI-client Python code

Thinking, Claude's reasoning before it answers, is switched on differently across models in Anthropic's OpenAI SDK compatibility layer. A small lookup table keeps one call site working while you test several models.

```python
import os

from openai import OpenAI

client = OpenAI(
    api_key=os.environ.get("ANTHROPIC_API_KEY"),
    base_url="https://api.anthropic.com/v1/",
)

EXTRAS = {
    "claude-opus-5-6": {},
    "claude-sonnet-4-6": {
        "extra_body": {"thinking": {"type": "enabled", "budget_tokens": 2000}}
    },
}

for model, extras in EXTRAS.items():
    response = client.chat.completions.create(
        model=model,
        max_tokens=6000,
        messages=[{"role": "user", "content": "Plan a three-stop bike route."}],
        **extras,
    )
    print(response.choices[0].message.content)
```

**The empty entry.** Claude 5 and later models, including Claude Opus 5.6, and Claude Mythos Preview have thinking on by default. They get no `thinking` field.

**The filled entry.** Every other model needs `{"type": "enabled", "budget_tokens": N}`. It travels in `extra_body` because the OpenAI SDK defines no `thinking` parameter. The budget must be 1,024 or more and smaller than the output cap you set, whether `max_tokens` or `max_completion_tokens`. Here 2,000 fits under 6,000.

**Adding rows.** Do not write `{"type": "adaptive"}`, which returns a 400 error, and do not rely on `reasoning_effort`, which is ignored. Some models reject `enabled` in the native Claude API. For those, the layer turns `enabled` into adaptive thinking, and `budget_tokens` stays mandatory although it changes nothing.

**What the shared call omits.** It sets neither `temperature` nor `top_p`. On Claude 4.7 and later models and Claude Mythos Preview, a `temperature` under 1 or a `top_p` other than the default `0.99` produces a 400 error.